**Q: Minimum Claude Code and Claude Desktop versions for auto mode after February 16, 2027?**

Claude Code 2.1.345 or later, and Claude Desktop 19.9903.1 or later. Anthropic set these minimums in its December 18, 2026 deprecation notice for auto mode. From February 16, 2027, auto mode will require server-side safety checks and client-side checks will stop working, so Anthropic asks users of Claude products to be on those versions before that date. Users who stay on older releases may lose access to auto mode.